**Effort, budgets and the levers that follow them**

Effort and budgets mark a boundary in Claude API cost work. Earlier levers such as prompt caching and batch processing reduce spend without lowering output quality. From effort and budgets onward, including model choice and multi-model architectures, each lever gives up some capability in return for a smaller bill. For that reason every one of them is validated on an eval, with a single change made per test.